"Claude Code for Service Delivery" is an on-demand Anthropic webinar with three stated learning topics. The first is how the best delivery teams are using Claude Code to transform client outcomes. The second is how to deliver full legacy modernizations with Claude Code. The third is what is different about Claude Code's approach to long-horizon, complex migrations compared with other tools. Boris Cherny, Head of Claude Code at Anthropic, leads the session.